**When pinning MCP tools, do I prefix each tool name with the server name?**

No prefix. In the beta MCP connector for the Messages API, the pinned `tools` array of an `mcp_toolset` takes each tool's `name` exactly as the Model Context Protocol server lists it, without the server name. An entry has three parts: `name`, `description` and `input_schema`. For a tool `echo` on a server called `example-mcp`, the entry is:

```json
{
  "name": "echo",
  "description": "Returns the text it receives.",
  "input_schema": {
    "type": "object",
    "properties": { "text": { "type": "string" } },
    "required": ["text"]
  }
}
```

The server is named separately, in the toolset's `mcp_server_name`. Pinning requires the `mcp-client-2026-09-15` or `mcp-client-2026-11-21` beta header.